**Held permission asks in unattended sessions**

With no one available to answer, a held permission ask in Claude Code is refused in a plain `-p` run, under `dontAsk`, and in a loop that cannot display a prompt, while a teammate working under a headless leader waits for that leader. In every case the route is the one taken without plugins: auto mode's classifier sees the ask, then the answerer does. The hold applies equally to terminal dialogs, the IDE pane, the desktop app's card and hosts. The mod doing the holding, against a person's installed plugins, is sec-default.